**Starting out with no Claude Agent SDK experience**

For a first-time user of the Claude Agent SDK, a full application is not the recommended place to begin. The advice is to run a minimal agent first and take on a larger project afterward. Two options serve this purpose. A developer who wants setup steps and a choice of TypeScript or Python follows the Agent SDK quickstart, while one who prefers cloning existing TypeScript code uses the Hello World project.